# Five mistaken assumptions about customer tokens in Linked billing

Linked billing lets an app bill a customer's Claude organization. It belongs to Claude Platform OAuth, a Beta Service whose endpoints and behavior can change. These assumptions about refreshing customer tokens at `auth.claude.com` are wrong.

**"A refresh token that was used can never return tokens again."** A refresh does replace the token that you sent, yet one repeat is allowed. The first time the replaced token arrives again within 30 seconds, it yields a new pair and revokes the pair that you never received. This is how you recover a lost answer. The repeat fails with `invalid_grant` if the token was under 30 seconds old when it was replaced.

**"Every `503` is safe to retry later."** Only a refusal is: a `503` with a `retry-after` header and also `"type": "error"` at the top level of the body. For that response and for `429`, nothing was revoked, so wait at least the `retry-after` time, or back off when a `429` has no such header. A `503` missing either mark counts as any other `5xx`, and the refresh might have worked.

**"`invalid_grant` always calls for a new link."** A suspended customer organization causes it too. Keep the refresh token and don't unlink, because the token works again after the suspension ends. Anthropic support, or your Anthropic account team if you have one, can confirm a suspension.

**"`unauthorized_client` clears up with a resend."** It often does after you fix the cause. If you changed or archived the operator service account, though, each refresh of a working token gets this error and resending is useless.

**"Every linked customer has an access token."** Approving only the deprecated scope gives a customer no access token of their own.